**A schema that passed on an older Claude model and now gets a 400**

Switching the model on an OpenAI SDK request can turn an accepted `response_format` schema into a rejected one. Claude 5.5 and earlier models are exempt from a rule that the OpenAI SDK compatibility layer applies to all others: keywords outside JSON Schema, such as a custom `x-order`, cause a 400 error. One nonstandard keyword is tolerated on enums, arrays, booleans, numbers, and strings, though it still fails on an object, within `allOf`, or beside `$ref`, `anyOf`, or `allOf`. That keyword is `nullable`.